**Q: Am I right that with Zoom RTMS I have to answer keep-alives on the media socket too, not just on signaling?**

Yes. Both RTMS WebSockets, signaling (control) and media (data), stay open through heartbeats. The server sends a Keep Alive Request, msg_type 12, and the client replies with a Keep Alive Response, msg_type 13. The Zoom plugin's RTMS reference in anthropics/knowledge-work-plugins shows the immediate reply:

```javascript
ws.send(JSON.stringify({
  msg_type: 13,
  timestamp: receivedMessage.timestamp
}));
```

It warns that failing to respond closes the connection. The timeouts it gives are about 60 seconds without a heartbeat response for signaling and about 65 seconds for media.